A code-review bot has a hand-written function that hunts for the final block of each outgoing message and attaches a cache marker. On Claude API message threads (beta), where later turns send only new messages, a top-level `cache_control` replaces that function. The API applies it to the last cacheable block of each request's `messages`, so every turn reads the earlier conversation from the cache and writes the new turn.

In this Python continue request for Claude Opus 5.6, `first` is the create response, which was requested with the same `cache_control`:

```python
second = client.beta.messages.create(
    model="claude-opus-5-6",
    max_tokens=1024,
    cache_control={"type": "ephemeral"},
    messages=[{"role": "user", "content": "Review the next diff."}],
    thread={"type": "continue", "previous_message_id": first.id},
    betas=["message-threads-2026-08-12"],
)
```

The field is fixed, so a value that differs from the create request returns a 400 error with `thread_fingerprint_mismatch`. It also takes one of the 4 breakpoints allowed on a request with `thread`. Caching starts only once the conversation reaches the minimum cacheable length.